How long can an application wait before continuing a stopped Claude turn? Up to a day in the ordinary case: the clock starts with the response that carried the resumption token, and the token lapses 24 hours later. Only 5 minutes are available when the token is of the `available_on_other_model` kind. Both lifetimes belong to Resumable Messages, in beta on the Claude API.